`permission_prompt` and `idle_prompt` are matchers for Claude Code Notification hooks, and the claude-automation-recommender skill (claude-code-setup plugin) recommends a hook for each. The `permission_prompt` hook can play a sound, send a desktop notification or log permission requests, so that a multitasking user never misses a permission prompt. The `idle_prompt` hook can play a sound or send a notification, so that the user knows when Claude is ready for input.